An architect at a design firm relabels her Cowork session with a new job number, yet the firm's billing sync still shows the old one. The developer searches the Activity Feed for a change event and finds nothing.

Both symptoms are expected in the Compliance API for Claude Enterprise. A local session, one running on the user's machine, is captured as a series of Claude API calls. Its `tags` object holds the tags sent with the latest retained call, so the new job number shows up only after the session makes its next call. The Activity Feed doesn't record tag changes on local sessions.

To stay current, the sync should poll `/v1/compliance/apps/sessions/local` with overlapping `updated_at.gte` windows. Each run sets the bound a few minutes before the previous run's start time and deduplicates the returned sessions on `id`. Tags are available to eligible Claude Enterprise organizations.